**Message Batches and user profile ID validation**

Creating a message batch on the Claude API checks only the format of the user profile ID, unless the workspace has a user profile attached. The ID is the `uprof_` value in the `anthropic-user-profile-id` header, and it attributes every request in the batch to one end customer. A well-formed ID that would fail the rest of the check, such as one from a different organization, doesn't block creation. Each request in the batch then fails with an `errored` result containing an `invalid_request_error`.